`anthropic::platforms::bedrock_mantle` is the Rust SDK module for Claude in Amazon Bedrock on the `bedrock-mantle` endpoint. Its `ClientBuilder::from_env()` starts a builder, `.region()` sets the AWS region, and `.build()?` yields the client. `MessageCreateParams::new` takes the model ID, the messages and the token limit, in that order. After `client.messages().create(params).await?` completes, `message.text()` gives the reply from Claude Opus 5.5.

```rust
use anthropic::{
    platforms::bedrock_mantle,
    types::messages::{MessageCreateParams, MessageParam},
};

let client = bedrock_mantle::ClientBuilder::from_env()
    .region("us-east-1")
    .build()?;

let question = MessageParam::user("Hello, Claude");
let params = MessageCreateParams::new("anthropic.claude-opus-5-5", [question], 1024);
let message = client.messages().create(params).await?;
println!("{}", message.text());
```